**Briefing: Who Approves a Zoom App, and What Meetings Show**

Three Zoom mechanisms govern or reveal an app's access: admin pre-approval, role requirements on scopes, and the Active Apps Notifier. This briefing summarizes them as described by the zoom-oauth skill, a reference inside the partner-built Zoom plugin in Anthropic's knowledge-work-plugins repository.

**Pre-approval.** On some Zoom accounts, users cannot authorize an app until a Marketplace admin has pre-approved it. A user on such an account can ask their admin for that pre-approval. Account-level apps, meaning those with admin scopes, additionally require appropriate role permissions.

**Roles and classic scopes.** A scope is a permission granted to an app through OAuth. Classic scopes, the legacy kind found on previously created apps, come in three levels with different reach and different requirements:

| Level | Reach | Requirement |
|---|---|---|
| User-level | An individual user's data | None listed |
| Admin-level | The whole account | Admin role |
| Master-level | Master-sub account setups | Account owner |

**Visibility in meetings.** The Active Apps Notifier, abbreviated AAN, is an in-meeting feature that shows which apps have real-time access to content. It appears as an icon with a tooltip, and it presents three things: information about the app, the type of content being accessed, and the account that approved the app. Support starts at Zoom client 5.6.7 and at Meeting SDK 5.9.0, and covers later versions of each.